**One of my custom tools for the Claude Agent SDK (Python) only reads data, and another one deletes things. Can I label them differently?**

Yes, through tool annotations. `SdkMcpTool`, the dataclass that defines an SDK MCP tool made with the `@tool` decorator, includes this field:

```python
annotations: ToolAnnotations | None = None
```

It accepts a `ToolAnnotations` value. The available annotations include `readOnlyHint`, `destructiveHint`, `openWorldHint` and `maxResultSizeChars`. For your case, `readOnlyHint` is the one to look at for the tool that reads data, and `destructiveHint` for the tool that deletes. Annotations are optional: the field defaults to `None`, and it is the only `SdkMcpTool` field with a default. The other four fields are `name`, `description`, `input_schema` and `handler`.